`claude-3-7-sonnet-20250219`, `claude-3-5-haiku-20241022` and `claude-3-haiku-20240307` are Retired Claude 3-generation models, no longer available on Anthropic-operated platforms such as the Claude API. The first was deprecated on October 28, 2025 and the second on December 19, 2025, and both were retired on February 19, 2026. The third, `claude-3-haiku-20240307`, was deprecated on February 19, 2026 and retired on April 20, 2026.